Sharing settings in Claude Design control who can open a design and what they can do with it: view, comment or edit. Designs, the visual work that Claude builds from a conversation, start private to their creator. These settings can't be changed in the Claude app for iOS and Android, which is a known limitation of the mobile app. Changing them requires Claude on web or desktop, where the "Share" button offers the choices.